**Briefing: What the `[usage]` Line Shows in computer-use-best-practices**

The computer-use-best-practices quickstart, part of Anthropic's claude-quickstarts repository, prints a `[usage]` line on every turn. It reports `cache_read` against `in`, which lets a developer watch the prompt-cache hit rate, and it also records advisor tokens.

*Where cache reads come from.* In `loop.py`, a `cache_control: {"type": "ephemeral"}` breakpoint goes on the system prompt and a second goes on the last tool-result block of the most recent user turn. The next call can be served from cache up to that breakpoint, at a lower price and with noticeably lower latency. The price of a cache read differs by model.

*Why they disappear.* A cache hit requires the request prefix to be byte-identical from one call to the next. The README describes the naive way to bound screenshot history as "keep the last N images, replace older ones with a placeholder". Past N images, each turn swaps out a different image, and every turn misses the cache.

*How to observe it.* Setting `cfg.image_prune_strategy` to `"simple"` runs that cache-hostile keep-the-last-N behaviour for comparison with the default, `"interval"`. A third value, `"none"`, turns pruning off entirely.

*Extra rows.* The experimental advisor tool is enabled with `enable_advisor_tool = true`, through `config.toml` or `CU_ENABLE_ADVISOR_TOOL=true`. It lets the executor model ask a more capable model, Opus by default, for strategic guidance mid-generation. Every advisor call adds one row with the advisor model's tokens, billed separately from the executor's. Advisor-side caching is set by `advisor_caching`, whose `"5m"` default suits an agent loop because the README places break-even at roughly three advisor calls per conversation. The README does not recommend the advisor generally and tells developers to check on their own workload whether better quality justifies the added cost and latency.